Leaving one field out of a configuration object or list entry can invalidate the whole object or entry in Claude Desktop on third-party (3P) deployments. The app reacts in one of three ways, and the key determines which: it substitutes a restrictive value, behaves as if the key had never been set, or discards only the faulty entry. Fields whose absence has this effect, such as `serverName` in an `orgPluginSettings` entry, are labeled "required".